**Will Claude still remember what it knows about me once my personal account moves to my employer's organization? And my Claude Code setup?**

It depends on the organization's settings. Claude's memory from chats and projects moves into a Team or Enterprise organization unless the organization has memory turned off. Even when memory is on, the organization's settings may keep part of it from moving. Claude Code memory follows a different condition, which it shares with personal settings such as tool settings, notification preferences, and consents. These move unless your organization account already has its own values set, in which case the ones from your personal account don't come over.